**Q: I've tried every fix I could find and Claude Code still won't install. Where do I report it, and what should I include?**

Go to the Claude Code GitHub repository's issues page at https://github.com/anthropics/claude-code/issues. Look through the known issues for your install or login problem first. If nothing matches, open a new issue and include three things:

1. Your operating system
2. The install command you ran
3. The full error output

One distinction to keep in mind: if the trouble is with your account and not the install, such as a login loop, a subscription that isn't recognized, or a disabled organization, contact Anthropic support instead.